Bids close in seconds on a live auction app, so its helper that answers buyers' questions about lots asks Claude Opus 5 for quicker replies with `speed: "fast"`. The team plans a move to Claude Opus 5.6 and wonders whether the setting simply carries over.

That setting requests fast mode, and it works only where the new model offers fast mode. If fast mode isn't available for a Claude Opus 5.6 request, `speed: "fast"` makes the request return an error. Code migrating from Claude Opus 5.5, Claude Opus 5 or Claude Opus 4.6 is affected.

Claude Opus 5.6 has fast mode on Claude Models on Google Cloud (Anthropic managed) and on Claude Models on Google Cloud (Google managed). The team should check availability for its own platform before switching. Where it's missing, the auction helper can use Claude Opus 5.5 or move to standard speed.